### Still seeing the old workspace's resources

*"Ran the command below in the `ant` CLI. Everything I fetch from the Claude API under `other-ws` still comes from the previous workspace. What did I miss?"*

```bash
ant profile set workspace_id wrkspc_01... --profile other-ws
```

A new sign-in. Your edit went into the profile config, but the credentials stored for `other-ws` were issued earlier and weren't rebound. A sign-in token is scoped to its workspace, so the CLI sees only what belongs there. Issue a token for the new workspace:

```bash
ant auth login --profile other-ws
ant auth status
```

Check the `(active)` rows in the status output to confirm the workspace. One side effect: a sign-in that names a profile makes it the active one, so run `ant profile activate default` if you want `default` back.